Olu is a data engineer loading old agent transcripts into a warehouse table. He needs to decide on columns, and the compiler rejects his attempt to read text straight off each record's payload.

Each record that `getSessionMessages()` returns in the TypeScript Agent SDK is a `SessionMessage` with six properties. `type` is the role: `"user"`, `"assistant"` or `"system"`, the last only when `options.includeSystemMessages` is `true`. `uuid` uniquely identifies the message, and `session_id` names the session it belongs to. `message` is the raw payload from the transcript. `parent_tool_use_id` and `parent_agent_id` are each `string | null` and describe subagent origin; `parent_agent_id` requires Claude Code v2.1.202 or later.

The compile error arises because `message` is typed `unknown`. Olu stores it whole:

```typescript
import { getSessionMessages } from "@anthropic-ai/claude-agent-sdk";

async function toRows(sessionId: string) {
  const messages = await getSessionMessages(sessionId);
  return messages.map((m) => [m.uuid, m.session_id, m.type, JSON.stringify(m.message)]);
}
```